An incident-response copilot has investigations that stay open for days on Claude Mythos 5. The team wants to upgrade in the middle of them and keep a rollback path. They ask whether the model's earlier reasoning survives a switch in each direction.

That reasoning lives in `thinking` blocks, and compatibility runs one way. Claude Mythos 5.2 reads Claude Mythos 5's blocks, so a conversation that moves from `claude-mythos-5` onto `claude-mythos-5-2` keeps its earlier reasoning.

A rollback behaves differently. Claude Mythos 5 can't read Claude Mythos 5.2's blocks. The API drops them and the request succeeds, so no error marks the loss and Claude Mythos 5 continues without that reasoning. The copilot should keep passing `thinking` blocks back unchanged on every turn, including empty ones. Claude Mythos 5.2 is available only to organizations verified through Anthropic's verification programs.